Exporting your Claude data is the recommended step before deleting a Claude account if you wish to keep that data. The timing matters because deletion is permanent and you lose access to saved chats once the account is gone. Finish the export first, and only then use "Delete Account" under Settings > Account.